Every time Ravi runs his full test suite inside Claude Code, pages of passing-test output fill the conversation. His workaround is to run the tests in another terminal and paste the failures back by hand.

A subagent does that filtering for him. Subagents are helpers that work in their own context window, and isolating high-volume operations is one of their most effective uses. Running tests, fetching documentation, or processing log files can consume significant context. When Claude delegates such work, the verbose output stays in the subagent's context and only the relevant summary returns to the main conversation.

Ravi can ask for this in plain language:

```text
Use a subagent to run the test suite and report only the failing tests with their error messages
```

The subagent sends its own requests, which count toward the same usage limits as his main conversation.